**Go backend, TypeScript frontend: which SDK docs will Claude load?**

*Our repo has both a `go.mod` and a `tsconfig.json`. If I use the `claude-api` skill, do I have to set a language somewhere so that it doesn't hand me the wrong examples?*

You normally don't have to tell it. The `claude-api` Agent Skill, which gives Claude reference material for the Claude API, works out the language by examining project files. A `go.mod` points to Go, a `tsconfig.json` to TypeScript and a `requirements.txt` to Python, and the skill loads the documentation that matches. Your repository uses two languages, so Claude asks which one applies, and you answer Go or TypeScript depending on where the API calls live.